The `match: {}` catch-all policy in a Claude apps gateway's `gateway.yaml` acts as the base for role policies. Keys that a role policy's `desktop` block (its Claude Desktop settings) leaves unset are filled in from the base's `desktop` block, just as with `cli` blocks. Where both set a key, the role policy's value wins, except for `disabledBuiltinTools` and `builtinToolPolicy`, which keep the base's restriction. Arrays and nested objects are replaced whole: setting `banner.text` in a role policy drops the base's `banner.backgroundColor`. Under `policy_mode: layered`, `managedMcpServers` follows its own merge rule.